`retrieve`, `update`, `list`, `delete` and `archive` are the operations that Claude Managed Agents memory stores support in addition to `create`. Memory stores are workspace-scoped collections of text documents that persist across sessions, and they are in public beta. In the Python SDK these operations sit under `client.beta.memory_stores`. The `list` operation takes three filters: `include_archived`, `created_at_gte` and `created_at_lte`.